**Moderation examples and what they should include**

Moderation examples are samples that a team writes before developing a content moderation solution with Claude. The set holds two kinds: content that should be flagged and content that should not. It should also contain edge cases and challenging scenarios that might be hard for a moderation system to handle effectively. Once written, the examples are reviewed to produce a well-defined list of moderation categories.